Amazon Bedrock projects and IAM roles aren't something the Anthropic Terraform provider creates for Claude Managed Agents on Amazon Bedrock (`platform = "bedrock"`), and it doesn't verify that the project you name is real. You can stay with the `default` project, which applies when nothing is set, or supply an ID such as `proj_01AbCdEf23GhIj`. The argument that holds this `proj_` ID is `workspace_id`.